The Meeting SDK iOS Guide, part of the partner-built Zoom plugin for Claude in anthropics/knowledge-work-plugins, names the local SDK package that was checked to validate it: `zoom-sdk-ios-6.7.5.33005`. According to the guide, that package comes with `MobileRTCSample` and with Objective-C sample presenters. The package check is one entry in the guide's validation snapshot, next to its notes on documentation coverage and the API reference.